**A session that looks inactive but isn't counted that way**

A session on a Claude Code self-hosted runner (public beta, Team and Enterprise plans) may be paused on an MCP server's `elicitation/create` request, or on an approval that a running non-MCP tool asked for. It may also have finished its turn, not be waiting on its user, and still have a background task going. In cases such as these, the runner doesn't count the session as idle. Ordinarily, a finished turn or a turn waiting on its user is what makes a session idle.